If your repository depends on Git LFS, or your team usually clones over SSH, expect a gap when you bring it to self-hosted Claude Managed Agents. Neither one is supported for agents, and a session takes the repository's HTTPS URL when it is attached. Two further operations are also missing: deleting a branch and pushing a tag. To find out whether a given repository fits, compare it with the platform's Git settings and limits.